`response.content` in the Anthropic Python SDK holds the content blocks of a Claude API reply, and each block has a `type`. The expression below walks those blocks and returns the `text` of the first one whose type is `"text"`. Its second argument to `next`, an empty string, is the result when the reply contains no text block.

```python
response = client.messages.create(...)
assistant_message = next(
    (b.text for b in response.content if b.type == "text"), ""
)
```